An agent that ports a large test suite to a new framework checks in with a stronger model many times per session. Each check-in has that model read the growing transcript again, and the developer would like to stop paying full price for the repeated part.

The advisor tool (beta, header `advisor-tool-2026-03-01`) on the Messages API offers advisor-side prompt caching for this. It caches the advisor model's own transcript across calls within the same conversation. Enable it by setting `caching` on the tool definition, shown here in Python:

```python
tools = [
    {
        "type": "advisor_20260301",
        "name": "advisor",
        "model": "claude-opus-5-6",
        "caching": {"type": "ephemeral", "ttl": "5m"},
    }
]
```

This layer is independent of caching for the executor, the model doing the porting, which uses `cache_control` breakpoints. Advisor-side caching breaks even at roughly three advisor calls per conversation, so it suits a long session like this one.